Once the single-member enums are removed, some beta classes in Claude API C# SDK v13 (API version `2026-10-21`) have little or nothing for the caller to fill in, and their construction reflects that. With zero required properties left, empty parentheses are enough. With one left, its value can be passed as a constructor argument. The two cases are shown by `BetaManagedAgentsAlwaysAllowPolicy` and `BetaManagedAgentsTextBlock`:

```csharp
// No required property remains
new BetaManagedAgentsAlwaysAllowPolicy();

// One required property remains
new BetaManagedAgentsTextBlock("Hello Claude!");
```